Before a gardening retailer launches its plant-care chat, the product lead asks the developer, Ines, a direct question: what did Anthropic test about this model's safety before releasing it? Ines has only her own notes from a few dozen trial conversations with Claude Sonnet 5.5, and she would rather point to something written by the maker.

The document she needs is the Claude Sonnet 5.5 system card, which covers two subjects: the safety evaluations for Claude Sonnet 5.5 and the deployment decisions made for it. Anthropic publishes it at https://www.anthropic.com/document/claude-sonnet-5-5-system-card, on anthropic.com instead of platform.claude.com.

Ines should not confuse it with the similarly named system prompt, which is the set of instructions Claude Sonnet 5.5 uses on claude.ai and the Claude apps. The card at this address concerns Claude Sonnet 5.5 (model ID `claude-sonnet-5-5`), now a legacy model, so she notes the version when she shares the link.